Music teachers using a Windows lesson app want to see their own camera so they can frame their hands on the instrument. The app's C++ developer has an empty panel for this and would rather not draw frames herself.

The Zoom Video SDK's Canvas API does the drawing: the SDK renders directly to a window handle (HWND) that the app supplies. The Zoom plugin's Win32 pattern shows the self-view in one method:

```cpp
bool ZoomSDKManager::StartVideoPreview(HWND hwnd) {
    IZoomVideoSDKVideoHelper* videoHelper = m_pZoomSDK->getVideoHelper();
    
    // SDK renders directly to the window handle
    ZoomVideoSDKErrors ret = videoHelper->startVideoCanvasPreview(hwnd);
    return ret == ZoomVideoSDKErrors_Success;
}
```

`m_pZoomSDK` is the app's `IZoomVideoSDK` object, and its `getVideoHelper()` returns an `IZoomVideoSDKVideoHelper*`. Calling `startVideoCanvasPreview(hwnd)` with the panel's handle starts the preview there. The call returns a `ZoomVideoSDKErrors` value, and comparing it with `ZoomVideoSDKErrors_Success` tells her whether it worked.